Amazon Bedrock AgentCore Gateway supplies MCP tools to agents in Claude Managed Agents on Amazon Bedrock (beta). AWS's Web Search Tool is among the tools that it provides. Access to a gateway's tools is controlled by two things: the IAM role of the session and the gateway's own authorization.